# Troubleshooting: A Claude Agent SDK Plan-Mode Run Finished, but No Plan Was Captured

**Symptom.** A Python agent built on the Claude Agent SDK runs with `permission_mode="plan"`, the mode in which it plans without executing. The run completes, but searching the response text for `<plan>` tags finds nothing.

**Likely cause.** The plan went somewhere else. A plan-mode agent may print it into the message stream, save it with the Write tool to `~/.claude/plans/` (Claude's internal plan system), or save it with the Write tool to a custom path. Only the first shows up as response text.

**Fix 1: watch for Write calls.** If the agent saved a file even though the prompt told it not to, the text can be recovered from the stream. For each streamed `msg`, record the `content` parameter of any Write call:

```python
if hasattr(msg, "content"):
    for block in msg.content:
        if hasattr(block, "type") and block.type == "tool_use":
            if hasattr(block, "name") and block.name == "Write":
                if hasattr(block, "input") and isinstance(block.input, dict):
                    if "content" in block.input:
                        write_tool_content.append(block.input["content"])
                    if "file_path" in block.input:
                        write_tool_paths.append(block.input["file_path"])
```

Both lists start empty before the run.

**Fix 2: accept untagged output when it is long enough.** The plan may be present without tags. The Claude Cookbook's chief of staff notebook (configured for `claude-opus-5-5`) uses the raw content in that case, provided it exceeds 500 characters. The threshold keeps empty plan files from being written while still saving partial information.

**Fix 3: search in order and fail loudly.** The notebook tries the message stream, then the captured Write calls, then `~/.claude/plans/`. When all three yield nothing, it raises a `RuntimeError` whose message names the places checked and any paths that the Write tool attempted to save to.